**The question before the assessment**

Before anyone runs a privacy impact assessment (PIA), an earlier question comes up: "does this thing even need one?" If it does, the follow-ups are what kind and what is blocking the way. Anthropic's Privacy Counsel plugin in the claude-for-legal repository splits the work in two. Its PIA generation skill produces the full assessment, while a quicker step ahead of it only settles whether and on what terms one is needed, then offers to move on to generation if it is. That quicker step is `use-case-triage`.